An advisor tool setup names two models, and changing only one of them can break it. Say the executor, the model that consults the advisor, has been upgraded to Claude Fable 5.2 while the advisor still points at `claude-fable-5-1`. That pairing doesn't meet the requirement: a Claude Fable 5.2 executor needs a Claude Fable 5.2 or Claude Mythos 5.2 advisor. Edit the advisor's `model` so it reads `claude-fable-5-2` or `claude-mythos-5-2`.